**Narrowing MCP access to particular Managed Agents agents**

If an authorization server checks only the issuer, every agent in the customer's organization can get access. One way to narrow that is by the ID of the agent that makes the call. A policy built this way has to allow for inline agents and outcome evaluations, where the ID presented is that of the session's agent. Anthropic supplies the value in the `agent_id` claim of the workload authorization grant, the signed JWT used by Claude Managed Agents in a beta that you request access to.